While writing a cost review script for a game studio, a developer fetches individual limit records by ID and flags everyone with an empty value as "uncapped". A manager asks whether that label can be trusted.

It cannot, given how the Spend Limits API for Claude Enterprise organizations defines the field. `GET /v1/organizations/spend_limits/{id}` returns a configured spend-limit row, and on that row an `amount` of `null` says only that no numeric spend limit is set. It does not reveal whether the member is unlimited or restricted to their plan's included usage.

The answer lives in the member's effective row, the resolved limit returned by `GET /v1/organizations/spend_limits/effective`. There, `null` means unlimited and `"0"` means no use of Claude beyond included usage. The script should base its label on that endpoint and keep the by-ID call for inspecting a configured row.